**Where "workspace keys survive removal" isn't true**

An admin planning to remove a developer from a Claude Platform organization may count on workspace API keys carrying on afterward, and in general they do. That assumption needs one check: which workspace does the key live in? There is a workspace in which each key is tied to the member who made it, so the developer's removal disables the keys they created there. That workspace is the Claude Code workspace.